`limit` is an optional numeric query parameter on the Claude API's List Federation Rules endpoint (`GET /v1/organizations/federation_rules`). It sets the number of results per page. The default is 20, the minimum is 1 and the maximum is 100. The request below asks for the maximum, and its bearer credential must be an `org:admin` OAuth access token because Admin API keys are not accepted.

```bash
curl "https://api.anthropic.com/v1/organizations/federation_rules?limit=100" \
    -H 'anthropic-version: 2026-10-21' \
    -H "Authorization: Bearer $ANTHROPIC_API_KEY"
```